**One policy per managed file or MDM profile in Claude Code**

A Claude Code managed settings file or MDM profile hands the same policy to everyone it reaches. Giving one group of developers different rules therefore means deploying a different file or profile to that group. Two other options support groups: on an Enterprise plan, server-managed settings can give each group its own configuration, and a self-hosted Claude apps gateway delivers managed settings per IdP (identity provider) group.